Maven users following the Claude API Java quickstart write two sets of coordinates. One describes their own project (group `com.example`, artifact `quickstart`, version `1.0-SNAPSHOT`), and the other describes its single dependency, the Anthropic Java SDK (group `com.anthropic`, artifact `anthropic-java`, version 3.27.0). Alongside them sit `modelVersion` 4.0.0, a compiler release of 25 and UTF-8 source encoding. All of this is saved as `pom.xml`.

```xml
<modelVersion>4.0.0</modelVersion>
<groupId>com.example</groupId>
<artifactId>quickstart</artifactId>
<version>1.0-SNAPSHOT</version>
<properties>
  <maven.compiler.release>25</maven.compiler.release>
  <project.build.sourceEncoding>UTF-8</project.build.sourceEncoding>
</properties>
<dependencies>
  <dependency>
    <groupId>com.anthropic</groupId>
    <artifactId>anthropic-java</artifactId>
    <version>3.27.0</version>
  </dependency>
</dependencies>
```